**`claude --resume` and `--continue`: which model you get**

`claude --resume` and `claude --continue` reopen a saved Claude Code session, and the session normally keeps the model it was saved on. There are exceptions, such as a retired saved model, in which the session follows the usual model priority order instead. To resume on a model of your choice, set `ANTHROPIC_MODEL` or pass `--model`:

```bash
claude --continue --model opus
```